A marketing director at a furniture retailer keeps ad spend in one tool, website traffic in another, customer records in a third and newsletter results in a fourth. Before each quarterly review he wonders whether a single Claude add-on could reach all of them.

The Claude marketplace listing for Supermetrics Marketing Analytics says the plugin lets users query data, analyze performance and manage ad campaigns across 200+ platforms. According to that listing, its coverage spans six areas: advertising, analytics, social media, CRM (customer relationship management), ecommerce and email marketing. His four scattered tools fall under advertising, analytics, CRM and email marketing, so each category he works in is on the list, though he still needs to check his specific products against the supported platforms. The plugin is added to Claude with the listing's "Add to Claude" button.